**Value shapes in a Claude API review notice response**

*Q: I modeled a review notice's `kind` as a plain string and `case_ids` as one ID. Did I get the types right?*

Not according to the example response of Get Review Notice (`GET /v1/compliance/review/notices/{notice_id}`), the beta Claude API endpoint that reads one compliance review notice from Anthropic. There, `kind` is an object with its own `type`, and `case_ids` is an array of strings. The top-level `type` is `"compliance_review_notice"`, separate from the `type` nested inside `kind`. Both `created_at` and `respond_by` are timestamps. The relevant part of the example looks like this:

```json
{
  "case_ids": ["string"],
  "created_at": "2019-12-27T18:11:19.117Z",
  "kind": {"type": "response_requested"},
  "respond_by": "2019-12-27T18:11:19.117Z",
  "type": "compliance_review_notice"
}
```